**`stop_reason` as the condition of a multi-tool loop**

`response.stop_reason` says why Claude ended a response, and the Claude Cookbook's multi-tool loop with extended thinking (Claude Sonnet 5.5, Anthropic Python SDK) uses it as its condition. While the value equals `"tool_use"`, the loop runs the requested tools and sends a follow-up request. Any other value makes the loop treat that response as the final answer. In the example run about a London tech meetup, the final response had the stop reason `end_turn`.

```python
while response.stop_reason == "tool_use":
    ...  # run the tools, append results, send the follow-up request
    if response.stop_reason != "tool_use":
        ...  # final answer
```